Hoping to force a refresh, a developer on a museum audio-guide product re-saved the lead agent with a small system prompt change. The fact-checking helper had recently reached version 3, yet the lead kept calling the older one.

Claude Managed Agents (beta) behaves this way on purpose. When an update to a delegating agent omits the `predefined_agents` list, the versions already pinned remain in place. To move forward, the update must send a `subagents.predefined_agents` list that references the newer version:

```json
{
  "multiagent": {
    "type": "multiagent_20261001",
    "subagents": {
      "type": "enabled",
      "predefined_agents": [
        { "type": "agent", "id": "agent_01J8XkN5uT3vHpLqRfWdY2", "version": 3 }
      ]
    }
  }
}
```

An entry sent without `version` gets pinned to the helper's latest version at the time of that update. The `multiagent_20261001` type is unavailable on Amazon Bedrock.